The swap in background compaction (beta, Claude Platform) happens when the compaction response arrives with `stop_reason` `"compaction"`. The application drops exactly the messages that the request held from the front of its history and puts the returned message, which carries the summary block, in their place. Every later turn stays after it. If the request held messages 1 to 5 and messages 6 to 8 arrived while it ran, the new history is the compaction block followed by messages 6 to 8.